Whenever the automated risk rating fails to come back, Arjun's release team is blocked by a red check. He would prefer a fallback in those cases, such as a verdict that asks for two people.

In Claude Approvals, a public beta for Team and Enterprise organizations, the rating is a classifier, and a missing answer normally reads as `error` or `incomplete`. An override is a conditional part of a rule that picks a different verdict. To set the fallback, Arjun puts an override on `= error` or `= incomplete` above the overrides that read the answer. For his `change_risk` classifier, such a condition is `"repo/change_risk = incomplete"`.

One catch explains his red checks: an override can't choose another verdict for an answer missing from the rule's own `if`. He has to move the comparison that reads the classifier out of the rule's `if` and into an override.